A mid-run rubric change during eval hill-climbing on a Claude-powered app carries three follow-up duties. Everything is re-graded under the new rubric. The shift between old and new grades is quantified. Then a decision is made, together with the user who owns the app, on whether the rounds already completed still stand. The rubric is the set of criteria that the eval's grader scores against, so editing it can alter the scores of earlier rounds.